Two servers sit behind one Service when self-hosted Claude Managed Agents runs on Kubernetes, and you find them in the namespace `cma-server`. The database schema those servers depend on is applied by the same Helm chart that starts them, so the SQL you run beforehand only creates a PostgreSQL role, grants it, and creates the database. The chart responsible for both the schema and the servers is `cma-server`, from the release archive.